**Q: Does `/tracking-audit` in the Adspirer plugin repair broken conversion tracking for me?**

It does not make repairs. The `/tracking-audit` command of the Adspirer Marketing Analytics plugin for Claude is a read-only audit. It grades conversion tracking across your ad platforms, GA4 (Google Analytics 4), Tag Manager and the Meta Pixel, and it then lists the gaps to fix. You come away with an assessment and a list of problems, while the fixing happens outside the command. This fits the plugin's listing, which says that Adspirer Marketing Analytics never changes your accounts.